**Q: My hand-written loop assumes one tool call per Claude response, but I just got several back at once. Is that a bug? I was sure it was one call per turn.**

That's the default behavior of the Claude API: Claude may request multiple tool calls in a single response. To cap it at one, add `"disable_parallel_tool_use": true` inside `tool_choice`, the parameter that controls when Claude uses tools:

```json
{"type": "auto", "disable_parallel_tool_use": true}
```

The flag can be included with any `tool_choice` value, and it limits Claude to at most one tool per response. Note the words "at most": with `auto`, Claude still decides whether to use a tool, so your loop must also handle a response with no tool call.